**Q: I figured I'd add signature checking after the connection test passes and look up the Inference hooks secret then. Fine?**

The lookup part won't work. In Claude Enterprise Inference hooks, the webhook signing secret is generated the first time you save the endpoint of your AI security server, the service that returns allow or deny verdicts. claude.ai reveals it once. Copy it and store it securely before you click **Next**, because it can't be retrieved afterward; rotating it is the only remaining option.

The connection test is also signed. Every request your server receives carries a signature to verify with that secret, the test included, so have the secret available to your server before you click **Test connection**.